**The refusal note: one gain, one cost, one gap**

The refusal note is a `user` message text that informs Claude Opus 5.6 of a safety classifier stop and tells it to accept the stop. Anthropic's testing found a gain: the model argued with refusals less often. It also found a cost: other parts of the stopped request were more likely to be left unfinished. The gap is that the note doesn't prevent another refusal. While the refused request remains in the conversation, it can be refused again until the context is reset.